# Test plan for a custom hillclimb adapter

A custom adapter converts a team's run directory into `state.json`, the state schema v2 file consumed by the hillclimb report renderer in the Claude API skill's eval tooling. These five tests target the rules that such an adapter has to respect.

**Test 1: envelope.** Parse the output as JSON and confirm that `schema` equals `"hillclimb/v2"` and that field names use `snake_case`. Assert that `metrics`, `variants` and `examples` are arrays, since all three are required.

**Test 2: variant order.** Feed in a fixture whose candidate variant is discovered before the baseline. The emitted `variants` array (`Variant[]`) must still begin with the baseline. Array order is preserved in this format, so the sequence that the adapter writes is significant.

**Test 3: row coverage.** Count the rows in the fixture's eval set and compare the number with the length of `examples` (`Example[]`). The array is defined as holding every row in the eval set, so a filtered subset fails.

```js
console.assert(state.schema === "hillclimb/v2");
console.assert(state.variants[0].id === "baseline");
console.assert(state.examples.length === evalRowCount);
```

**Test 4: grading definitions.** The `metrics` array (`Metric[]`) declares what each example is graded on. Check that it lists every dimension that the fixture grades.

**Test 5: sparse and rich fixtures.** Run one fixture that has none of the optional top-level fields `source`, `perf_fields`, `metrics_md` and `summary`. The report should render normally, because the renderer hides whatever is absent. Then run a fixture with reps, splits, judge explanations, attachments and CIs, and confirm that each of them shows up in `report.html`.

No test should fail merely because an optional field is missing.